**Why an MCP description can stay uncut after you set a length limit**

You might set a low character count in `CLAUDE_CODE_MAX_MCP_DESCRIPTION_LENGTH` and still find that Claude receives a long tool description or a long set of server instructions untouched. In Claude Code, that variable (added in v2.1.280) normally caps such text for the MCP servers in a session, but one group sits outside it. Full-length delivery regardless of the variable applies to some of the MCP servers hosted by Anthropic at `api.anthropic.com`.